A recipe-scaling app has an agent that should reach one nutrition service and nothing else on the internet. Its developer wants to know which switches exist and where each one starts.

In Claude Managed Agents (beta), a cloud environment defines the sandbox where the agent runs. With `limited` networking, three fields inside `networking` govern outbound access:

- `allowed_hosts` names the hosts the sandbox can reach.
- `allow_mcp_servers` adds the MCP server endpoints configured on the agent.
- `allow_package_managers` adds a set of public package registries and code hosts.

Both booleans default to `false`. Turning either one to `true` grants access beyond `allowed_hosts`, so the recipe app leaves both unset. In the Python SDK:

```python
environment = client.beta.environments.create(
    name="recipe-nutrition",
    config={
        "type": "cloud",
        "networking": {
            "type": "limited",
            "allowed_hosts": ["nutrition.example.com"],
        },
    },
)
```

State the `limited` type explicitly, because an API create request that omits `networking` gets `unrestricted`.